Conversation history, with its code included, is copied to Anthropic when you submit a report from Claude Code. Three commands share this submission path: `/feedback`, `/bug`, and `/share`. An exception covers third-party providers such as Amazon Bedrock and setups without Anthropic credentials, where `/feedback` saves the report locally. The opt-out is the environment variable `DISABLE_FEEDBACK_COMMAND`, set to `1`.